**We're tidying up: a few experimental skills should go, and on our main skill we only want to prune old revisions. Same delete call for both?**

They are two different calls, because the Claude Skills API supports deletion at the skill level and at the version level:

```http
DELETE /v1/skills/{skill_id}                      # DeleteSkill
DELETE /v1/skills/{skill_id}/versions/{version}   # DeleteVersion
```

Use DeleteSkill for the experimental skills. Use DeleteVersion for each old revision of the main skill, passing both its `skill_id` and the `version` to remove. Build the URL carefully: a `DELETE` that stops at `{skill_id}` targets the skill, not one version. ListVersions (`GET /v1/skills/{skill_id}/versions`) shows which versions exist. The Skills API is out of beta, so skip the beta header.